**The edit is pushed, but the uninstall button is still there**

At two in the afternoon, Lena, a help desk lead at a furniture manufacturer, pushed an edited manifest to make a plugin mandatory. Ten minutes later a colleague reported that he could still see **Uninstall** in Claude Desktop on 3P, which had been open since morning. Lena wondered whether she had mistyped something.

Her edit to `.claude-plugin/plugin.json`, the manifest of a plugin in the system-wide `org-plugins/` directory, was correct:

```json
"installationPreference": "required"
```

A change to `installationPreference` takes effect at the next sync, and a sync happens when Claude Desktop launches or when a session starts. Her colleague had done neither since the file arrived. Once he relaunches the app or starts a session, the `"required"` value applies and **Uninstall** is hidden. The same timing holds for a change to `"available"` or `"auto_install"`.